**MCP tasks in Claude Code 2.1.347**

MCP tasks are long-running tool calls. Claude Code 2.1.347 added them in three places: in forks, in subagents in VS Code and Claude Desktop, and in both of those apps on Bedrock, Vertex and Foundry. Anyone who does not want them can turn them off with a variable:

```
CLAUDE_CODE_DISABLE_MCP_TASKS=1
```